**Our current ML router dumps anything odd into "Other" and someone re-sorts it by hand. Would switching to Claude cut that down?**

It could. What you describe is a common weakness of traditional ML systems: they often struggle with outliers and ambiguous inputs, and frequently misclassify them or default to a catch-all category like your "Other." Claude's natural language processing capabilities let it better interpret context and nuance in support tickets. For a router built on the Claude API, the potential result is fewer misrouted or unclassified tickets that need manual intervention. The reduction is a possibility rather than a guarantee, so check it by testing on ambiguous and edge-case tickets from your own history.